Priya runs the web portal for a tutoring agency. Her embedded video page is turned away whenever it tries to enter a call hosted by a partner school. The browser console shows this response from the Zoom Meeting SDK for Web:

```json
{
  "meetingStatus": 3,
  "errorCode": 4012,
  "errorMessage": "Anonymous joins are not allowed for this SDK app. Authenticate the Zoom user and provide a ZAK or OBF token."
}
```

The error-code reference in the Zoom plugin, part of Anthropic's knowledge-work-plugins repository, explains that error 4012 comes back with `meetingStatus` 3 and means the join carried no valid token to authorize it. It gives two ways to get one: generate an OBF token through the Zoom API, or fetch the user's ZAK token from `/users/me/zak`. Priya then passes the token when joining, using the `obfToken` join parameter for an OBF token or the `zak` join parameter for a ZAK token.